The effort parameter of the Claude API offers a set of levels, and each level represents a tradeoff between cost and quality. Effort also interacts with thinking, so the two settings should be considered together. The level is not locked for an entire conversation: Claude Platform provides two ways to change effort mid-conversation.